Players settle rules disputes with a board-game referee bot that consults two publishers' websites and nothing else. Its developer assumed that an agent which searches and reads the web needs the network fully open.

In Claude Managed Agents (beta), using only the `web_search` and `web_fetch` tools does not call for `unrestricted` networking when the sites can be listed. With `limited` networking, the cloud environment's `allowed_hosts` list governs those two tools as well, so the publishers go there. In the Python SDK:

```python
environment = client.beta.environments.create(
    name="rules-referee",
    config={
        "type": "cloud",
        "networking": {
            "type": "limited",
            "allowed_hosts": ["rules.example.com", "faq.example.org"],
        },
    },
)
```

The list has a side effect. Every host on it is reachable by code in the sandbox too, such as commands run through the `bash` tool, and not by the web tools alone.